**Q: My Bedrock agent is defined in Terraform with Anthropic's provider. Where do I set one approval rule as the default for the tools in its agent toolset?**

Set `tools.agent_toolset_20260401.default_config.permission_policy` on the `anthropic_beta_bedrock_agent` resource, which defines a Managed Agents agent on Amazon Bedrock. That attribute is the default permission policy for tools, and it controls whether tool calls are auto-approved or require confirmation. Three optional nested attributes are available: `always_allow`, `always_ask` and `auto`. None of them has fields listed in the schema.

```terraform
tools = [{
  agent_toolset_20260401 = {
    default_config = { permission_policy = { always_ask = {} } }
  }
}]
```

Individual tools such as `write` and `web_search` also have a `permission_policy` of their own under `configs`.